**Postiz: social media automation inside Claude Code**

Postiz is a plugin for Claude Code that automates work on social media accounts. Nevo David made it, and it is listed in the claude.com plugin marketplace, where it is described as a social media automation CLI, meaning a command-line interface. From within Claude Code, a user of Postiz can do four kinds of work: schedule posts, manage integrations (the social media accounts that have been connected), upload media and track analytics.

The plugin works across 28+ platforms. X, LinkedIn, Reddit, YouTube, TikTok, Instagram and Facebook are the seven that the listing names, and the total includes more.

Its CLI commands cover three jobs, which correspond to the stages of publishing. Some commands discover which social media accounts are connected. Others create multi-platform campaigns, which reach more than one platform. A third group monitors how posts perform.

Postiz handles work of two sizes. The smaller is the single-post workflow, in which a user prepares one post. The larger is the advanced campaign, which is based on JSON, a structured text format for data. Campaigns come with custom delays, draft mode, URL shortening, tags and batch operations. According to the marketplace listing, support for both simple workflows and advanced campaigns makes Postiz well-suited for automated social media management at scale.